**The `multiple-identities` example (Anthropic Terraform provider)**

`multiple-identities` is a Claude Managed Agents example in anthropics/terraform-provider-anthropic, found at `examples/managed-agents/multiple-identities/`. It creates resources under three identities, and it does so with aliased provider blocks. As with the repository's other examples for the Anthropic Terraform provider, it is a complete configuration that can be copied and run.